# Pull request: expose the `weather-mcp` server through our local MCP tunnel

**Context.** Our test setup follows the Docker Compose quickstart for MCP tunnels (Claude Platform, research preview). Until now the proxy, `mcp-proxy`, had one route, which pointed to the sample server. Our own server runs as `weather-mcp` on port 7000.

**Changes, in the order they must be applied.**

1. `weather-mcp` is added to `docker-compose.yaml`. Running it separately on the same Docker network would also be valid.
2. `config/mcp-proxy.yaml` gains a route.
3. After merging, run `docker compose restart mcp-proxy`.

**Resulting config.**

```yaml
listen_addr: ":8080"
tunnel_domain: abcd1234.tunnel.anthropic.com
tls:
  cert_file: /data/tls.crt
  key_file: /data/tls.key
routes:
  echo: http://hello-mcp:9000
  weather: http://weather-mcp:7000
```

Only `routes` changes. The other three top-level keys are untouched: `listen_addr` stays `":8080"`, `tls` keeps its two paths, and `tunnel_domain` holds the value that `TUNNEL_DOMAIN` supplied when the file was generated. The new line copies the pattern of `echo`, with the subdomain as key and the Compose service name plus port as target.

**Note for reviewers.** Edit the config on the host. All of the quickstart's mounts end in `:ro`, meaning read-only:

```yaml
# mcp-proxy
- ./config/mcp-proxy.yaml:/etc/mcp-gateway/config.yaml:ro
- ./data:/data:ro
# hello-mcp
- ./hello_server.py:/app/hello_server.py:ro
```

The proxy sees the file as `/etc/mcp-gateway/config.yaml`, and the certificate paths resolve through the `/data` mount.